**Two bug reports on our spreadsheet Agent Skill: it kicks in whenever someone says "spreadsheet," and it points to a file that isn't in its folder. Same root problem?**

No, these fall under two separate evaluation dimensions. The first is a triggering accuracy failure. Triggering accuracy asks whether an Agent Skill activates for the right queries and stays inactive for unrelated ones, and a Skill that fires on every spreadsheet mention, even when the user only wants to discuss data, fails the second half of that test. The missing file is an isolation behavior failure. Isolation behavior asks whether the Skill works correctly on its own, and referencing files that don't exist in the Skill's directory is the typical way to fail it. Log and gate them separately.